**Resume setup** is the button at `claude.ai/admin-settings/claude-tag` for an Owner who left Claude Tag setup partway through. Claude Tag is Claude working in a team's Slack channels, on Team and Enterprise plans. If the Slack workspace was already paired, the button continues from the next step. It doesn't bring back choices made on the launch step, because those aren't saved until **Launch Claude Tag** is clicked.